`keyword-clustering`, a skill in the Keyword Research Skills plugin that Automations.app offers in the Claude marketplace, groups keyword variants. Its listing gives two criteria for the grouping: overlapping organic URLs and user intent. The stated use of the skill is deciding which queries belong on one page and which need distinct pages.